SEP-2149, MCP Group Governance and Charter Template (created 2025-01-15, Final status), states that it has no direct security implications for the Model Context Protocol. It does describe an indirect link. Clear delegation of authority and clear decision processes support security by ensuring that decisions are made at appropriate levels and with proper accountability. The SEP is of the Process type and covers Working Groups and Interest Groups.